**Q: Do I really have to paste the full session id every time I want to attach to a Claude Code session or read its logs?**

No. Claude Code 2.1.290, released October 5, 2026, added name-based forms of both commands: `claude attach <name>` and `claude logs <name>`. Part of a session name works in place of the id, so you don't need the whole name either. For a session named `billing-refactor`, you could type:

```
claude attach billing
claude logs billing
```

If these forms don't work on your machine, run `claude --version` to confirm that you are on 2.1.290 or later.